**Local sessions as a series of captured calls**

A local session in the Compliance API is captured as the series of Claude API calls, known as inference calls, that a client on a Claude Enterprise user's machine makes during the session. Retention is applied to each of those calls individually rather than to the session as a whole. No lifecycle status exists on the server for such a session, so retention governs whether it is visible. The session object accordingly includes `updated_at` and has no `status` field.